**The `url` source type and its organization switch**

The `url` source type lets an `image` content block refer to an image hosted online in place of `base64` data, so Claude can read it by URL. An organization admin controls this through **Allow images and PDFs by URL** on the Claude Console's **Capabilities** page. The setting starts on, and changes can need up to an hour to apply. It exists only on the Claude API, Claude Platform on AWS, and Claude Models on Google Cloud (Anthropic managed). Amazon Bedrock and Claude Models on Google Cloud (Google managed) accept base64 sources only.